Background compaction is available with compaction on demand, the beta Claude API feature in which the application requests a server-written summary. The summary request runs while work goes on, and the application swaps in the compaction block when it arrives. This can be combined with keeping recent turns word for word. Compaction at a token threshold, also in beta, has no background mode, because it runs inside the request that reaches the threshold.